A mobile developer has agent definitions in two folders and has pasted the full location from his laptop's file browser into his Claude Code plugin's manifest. That value breaks the path rules in the plugin-structure skill, which is part of Anthropic's plugin-dev plugin. A custom component path in `plugin.json` must be relative to the plugin root, must start with `./`, and cannot be an absolute path. For his two folders, arrays are supported as the way to give multiple locations:

```json
{
  "name": "plugin-name",
  "agents": ["./agents", "./specialized-agents"]
}
```

Both entries begin with `./` and point to directories under the plugin root. Writing `specialized-agents` without that prefix would break the rule, and so would a path that begins at the top of his disk.